Claude Models on Google Cloud (Anthropic managed) matches the Claude API for vision, Claude's image input feature: it is available in the Messages API and in Claude Managed Agents, for all models, with no extra restriction attached. Its sibling, Claude Models on Google Cloud (Google managed), is narrower. It lists vision for the Messages API alone, accepts only base64-encoded images embedded in the request, and has a request size limit lower than the Claude API's.